**`/recap` and relayed requests in Claude Code**

`/recap`, a Claude Code slash command, was changed in version 2.1.284 (September 28, 2026) to decline with a short notice in certain cases. It declined when it arrived relayed from a chat thread, even the user's own thread, or when it came from a routine or a webhook. Typed in the terminal, the Claude apps, Remote Control, `-p` or an SDK host, the command ran as it had before.